**Seeing the result of a change without read access**

Changes succeed, but the confirmation step doesn't. At a construction firm, a project-setup script updates Claude's configuration in Slack and then fetches the same item again to print what was saved. The script's key was issued for making changes only.

This is how scopes work in the Claude Tag API, a beta for Claude Enterprise organizations only. An Enterprise Admin API key with `write:claude_tag` can call every `POST` and `DELETE` endpoint, but that scope doesn't grant reads. `GET` endpoints need `read:claude_tag`.

The follow-up fetch is unnecessary here. The response to a change still holds the changed resource, even for a key that has only `write:claude_tag`, so the script can print from that response body. If it later has to list or look up resources with `GET`, it needs a key that also has `read:claude_tag`.